# How to return results and failures from a slow tool in programmatic tool calling

With programmatic tool calling on the Claude API (code execution tool `code_execution_20260120` or later), Claude's code pauses in its container while your application runs a requested tool. These steps cover a tool that may be slow or may fail.

1. **Know the limit.** A pending call waits about 4 minutes for its result. After that, it raises a `TimeoutError` in the running code. The message lands in the `stderr` field of the `code_execution_result`, for example `TimeoutError: Calling tool ['query_database'] timed out (no response after 270s).`, alongside `return_code` 0. A supporting model such as `claude-opus-5-6` typically responds by retrying the call.

2. **Bound your own work.** Put a timeout on your tool's execution so that you have something to send before the pending call expires. For long operations, consider dividing the work into smaller chunks.

3. **Reply with a matching ID.** Build a `user` message containing a `tool_result` block. Set `tool_use_id` to the `id` of the `tool_use` block you are answering, and place the output, such as a JSON string of rows, in `content`. The running code receives that value.

4. **Report failures through the same channel.** When the tool errors, write the error as text in `content`:

```json
{
  "role": "user",
  "content": [
    {
      "type": "tool_result",
      "tool_use_id": "toolu_abc123",
      "content": "Error: Query timeout - table lock exceeded 30 seconds"
    }
  ]
}
```

Claude's code gets this string as the call's result and can handle it.

5. **Resume correctly.** The message may hold only `tool_result` blocks while programmatic calls are pending. Send it with the full conversation history, the `container` ID from the paused response and the original `tools` array.